Fifty percent cost is what offline batch processing offers on Claude's Messages API. A developer working on prompt caching faces different tasks: designing a prefix that stays stable, deciding where breakpoints go, and auditing for silent invalidators. Guidance on offline batches and on each of those three caching tasks is part of what Claude receives when the `claude-api` Agent Skill is triggered.